A nightly data-cleaning job written by Hana, an analyst, dies with an unhandled exception whenever the agent's run ends badly. The line that records which conversation to continue never executes.

This is expected behavior in the Claude Agent SDK: a single-shot `query()` raises in Python, and throws in TypeScript, after yielding an error result. The message loop therefore belongs inside try/except (try/catch in TypeScript), with the session ID captured inside the loop:

```python
async def main():
    session_id = None
    try:
        async for message in query(
            prompt="List the Python files under src/",
            options=ClaudeAgentOptions(session_store=store),
        ):
            if isinstance(message, ResultMessage):
                session_id = message.session_id
    except Exception as error:
        print(f"Session ended with an error: {error}")
```

Here `store` is her session store, the backend holding mirrored transcripts. If the failure was an error result, the loop has already set `session_id` by the time the exception arrives. A connection or process failure yields no result message, so `session_id` stays `None`.